Relaying every build by hand happened in one early test of the Claude Code Migration Kit, and its README judges that workable for a couple of rounds but not for fifty. With the denies in force during Step 4, fixer agents have no compiler access and still need build results, which they read from numbered `migration/build-output-rN.txt` files. The standard way to supply those is a process that a person launches a single time and that rebuilds whenever the tree changes: `scripts/build_daemon.sh`.